**After a failed parse, Claude hears about it**

Imagine that the fragments for a `make_file` call have been joined and the JSON parser rejects the result. Writing the file is off the table, because the tool cannot run on invalid or incomplete input. The application instead sends Claude a report of the failure. An exception covers strict tools: if the call's block stays open, nothing is reported and the next request omits that call. Unparseable input of this kind is a known possibility of the Claude API's fine-grained tool streaming, which skips server-side buffering and validation.